`roles/claude.admin` is the IAM role needed for resources that act on your whole organization when the Anthropic Terraform provider manages Claude Models on Google Cloud (Anthropic managed). `anthropic_external_key` and `anthropic_workspace` are two such resources. With `platform = "google_cloud"`, the provider authenticates through Application Default Credentials, so the account in question is the one behind those credentials. That account needs an IAM role on the project in any case, and configurations containing organization-wide resources call for this particular role.